**How the frontend learns about state changes and new components**

The React frontend of the email agent demo (anthropics/claude-agent-sdk-demos) hears about backend UI changes through its WebSocket connection. If the server has a component to display, the message carries an `instance` of type `ComponentInstance` plus a `sessionId` string, and its type is `component_instance`. After stored data changes, the message instead names the affected state in `stateId` and holds the state data in `data`, under the type `ui_state_update`.

```typescript
{ type: 'component_instance', instance: ComponentInstance, sessionId: string }
{ type: 'ui_state_update', stateId: string, data: any }
```